**For years I've picked whichever model has the lowest token rate and moved on. Is there any reason to treat Claude differently?**

Price is one of three things to weigh. Choosing a Claude model means evaluating capability, speed, and cost across the model family. The least expensive model can fall short on quality, while the most capable one can be too expensive at scale.

For the cost part, compare models on cost per completed task rather than per token. Among the newest models in Anthropic's cost measurements, the order from lowest to highest cost and capability is Claude Haiku 5.5, Claude Sonnet 5.5, Claude Opus 5.5, and Claude Fable 5.2. For high-volume work with outputs you can check, try Claude Haiku 5.5 first.